**How to Find the Classic Zoom Scope for an API Call**

An OAuth scope is a named permission that a Zoom app requests, and each classic Zoom scope is associated with particular APIs. These steps use the Zoom plugin in Anthropic's knowledge-work-plugins GitHub repository.

1. Open `skills/oauth/references/classic-scopes.md` under `partner-built/zoom-plugin`. The file lists the classic scopes with their associated APIs and cites https://developers.zoom.us/docs/integrations/oauth-scopes/ as where the list comes from.

2. Search for the API name and note the scopes that list it. Take "Get account's TSP information". It is absent from `tsp:read`, which is for viewing your TSP account info and covers only listing a user's TSP accounts and getting a user's TSP account. It appears under `tsp:read:admin`, which covers those two APIs as well.

3. Check whether reading and writing are split. In the TrackingField category, `tracking_fields:read:admin` lists "List tracking fields" and "Get a tracking field", while `tracking_fields:write:admin` lists only create, update and delete. An app that both lists and edits tracking fields therefore finds its APIs under two admin scopes. The scope `tracking_fields:master` lists all five, for sub account user tracking fields.

4. Read the description to see whose data is meant. The scope `user:master` is for viewing and managing a sub account's user information. Under it are "Create users", "List users", "Get a user", "Update a user" and "Delete a user", along with updates to email, password, status and settings. The entry also lists "Get a user's token", "Revoke a user's SSO token", "Bulk update features for users" and "Switch a user's account".